An engineer doesn't have to produce certificates by hand when deploying an MCP tunnel for Claude Enterprise. Given an Owner's setup token, the tunnel stack's setup component can generate a certificate authority (CA) and a server certificate, and add the CA by calling the beta tunnel certificate API. The certificate is for the stack's proxy, `mcp-proxy`, whose server certificate must come from a CA trusted by the tunnel.